**Textbook passage: direction and purpose in Managed Agents events**

An application that works with Claude Managed Agents (beta) exchanges events with a session in both directions. It sends events to the agent, and the session sends events back. This exchange covers streaming responses, interrupting or redirecting a session while it runs, and answering a session that has paused for input.

Outbound events serve two purposes. The `user.*` group starts the session and steers it as it progresses. Its most familiar member is `user.message`, which carries a list of content blocks:

```python
{
    "type": "user.message",
    "content": [{"type": "text", "text": "Summarize the repo README"}],
}
```

The second purpose belongs to `system.message`, which appends system-level context. A request for work therefore travels as a `user.*` event, while added system-level context travels as `system.message`.

Inbound events report the session's state and the agent's progress, and they come in three kinds. Session events include `session.status_idle` and `session.error`. Agent events include `agent.message`, which holds response text. Span events are the third kind.

The type strings in both directions share a convention, `{domain}.{action}`. In `user.message` the domain is `user` and the action is `message`. In `session.status_idle` the domain is `session` and the action is `status_idle`.

The names above apply to the stream. Webhook event types are separate, and some of them are spelled differently. A webhook reports the idle state as `session.status_idled`, with a final "d" that the stream's `session.status_idle` lacks, so a string comparison written for one channel may fail on the other.